**Add the new CA, then deploy a certificate from it (Claude Enterprise MCP tunnels)**

"Add the new CA to the tunnel" and "Deploy a certificate from the new CA" are consecutive steps in replacing the certificate authority (CA) of a server certificate you supplied to a Claude Enterprise MCP tunnel. The first is done with an Owner (Owner or Primary Owner) and comes before any deployment. The second renews your server certificate from the new CA on every install. To check the renewed certificate, use the new CA's `ca.crt`.